**Getting a refused bucket setup to go through**

Matching the refusal to its cause is how you finish creating a Google Cloud Storage bucket for Claude Platform's customer-owned storage (Enterprise Frontier Safeguards, beta). Ten minutes of waiting is the fix when a new project turns down a grant or the bucket. Allowing the accounts addresses a rejected grant to Cloud Storage or to an Anthropic account. Checking your other policies is the step when an organization policy blocks the bucket or its key. After any of these, rerun `terraform apply`; failures with no specific fix call for the same rerun, keeping folder and values unchanged.